Halfway through a long garden-planning chat, a landscaping app switches from asking for plant suggestions to asking for a shopping list. The code swaps in a different schema for that turn, and that turn is noticeably slow to start.

Two Claude API features meet here. Structured outputs enforce an output shape from a schema. The prompt cache reuses the already-sent prefix of a conversation. Changing the structured outputs format mid-conversation invalidates the prompt cache, and every uncached input token adds to the time to first token. If the shopping-list schema is new or changed, it also pays a one-time wait while it compiles.

Keep one format for the whole conversation. A single schema with room for both suggestions and a shopping list avoids the swap. Because this changes the shape Claude writes, confirm on the eval, the app's quality test set, that both kinds of reply stay complete.